A school's IT technician, Priya, built a Zoom chat bot that books the minibus through a card with a date box, a headcount box and a notes box. One teacher typed "next Tuesday-ish" as the date and "lots" as the headcount, and the booking code broke. She wants to know what she should have guarded against.

The team-chat skill in the partner-built Zoom plugin (GitHub repository anthropics/knowledge-work-plugins) names two pitfalls for form submissions with the Zoom Chatbot API. The first is to "Always validate types (dates, numbers) server-side," meaning Priya's own server checks that the date is a date and the headcount is a number when the webhook delivers them. The second is to "Treat submitted text as untrusted input," which applies to whatever teachers write in the notes box as much as to the other fields.